Migrated code sometimes fails even though the Claude API reports no error. This can happen to an application that ran Claude Sonnet 5.5 with thinking off and now calls Claude Sonnet 5.6 with adaptive thinking. Two changes explain it: the first content in a response may be a `thinking` block, and the model's thinking uses up part of the `max_tokens` limit (`MaxTokens` in C# and Go, `maxTokens` in Java and PHP). The fix is to revise how the application reads responses from Claude Sonnet 5.6.